**`BetaTargetStoreHeldErrorObject`**

`BetaTargetStoreHeldErrorObject` is an error in the Claude API's beta Dreams feature, returned with status 409 and `type: "conflict_error"`. It occurs when a request to create a dream (an asynchronous job that reorganizes a memory store) sets `output_behavior` to `update_existing` and another dream writing into the same memory store hasn't fully stopped. That other dream is `pending`, `running`, or has just stopped and is still finishing its last writes. The response sets the `x-should-retry` header to `false`.

```
type: "conflict_error"
message: optional string
```